# The four layers of Anthropic's emerging agent architecture

Anthropic describes the emerging architecture for general-purpose agents as a combination of four layers.

The first is the **agent loop**, the core reasoning system that decides what to do next. The second is the **agent runtime**, the execution environment that supplies code and a filesystem. **MCP servers** form the third layer and provide connections to external tools and data sources. The fourth is a **skills library**, a collection of Agent Skills, which are folders that package domain expertise and procedural knowledge. Anthropic condenses the division of labor into one line: "the loop reasons, the runtime executes, MCP connects, and skills guide." In its view, this separation makes the system comprehensible and lets each piece evolve independently.

The third and fourth layers solve different problems. MCP servers give the agent a connection to tools and data. Skills tell it how to use those connections well. Anthropic's example of the two cooperating is a competitive analysis skill, which might draw on web search, internal databases via MCP, Slack message history and Notion pages to synthesize a report. In that case MCP supplies the route to the databases, and the skill coordinates the sources.

Adding one skill shows how the library layer grows. Anthropic's frontend design skill carries specialized guidance on typography, color theory and animation, and it activates only when web interfaces are being built. The mechanism is progressive disclosure: at first only a skill's name and description are shown to the model, and the full instructions are read when the skill is needed. The design guidance therefore loads only when it is relevant to the task.